A 22% bracket is the default assumption for estimating federal income tax, and it comes with a note telling the owner to confirm the rate with their accountant. It is displayed with adjusted net income and the federal estimate itself. Adding self-employment tax to that federal income tax gives the total estimated annual liability. These are sections four and five of the quarterly estimated tax summary in tax-season-organizer, a skill in Anthropic's Small Business plugin.